A plant nursery's label-printing script sends Claude Opus 5.5 one request, performs the screen capture that comes back, and exits. No labels get printed, because the picture never returns to Claude and no further request is made.

What's missing is the last step of implementing the computer use tool (`computer_toolset_20260801`): the agent loop. The nursery's developer already has the two pieces it wraps, namely handlers that perform each action and processing code that turns Claude's `tool_use` blocks into `tool_result` blocks. The loop runs those pieces on each response, sends the results back to the Claude API in a user message, and repeats with the next response. Its stopping condition is a response with no member tool calls, meaning no `tool_use` block carrying `"toolset_name": "computer"`. Because this is a client toolset, the developer's application runs every call the loop encounters.